# Planning before generating: what realistic test data requires

A prompt template contains variables, written like `{{DOCUMENTS}}`, that are filled in at run time. Testing the template requires values that resemble production input. In the Claude Cookbook's Python recipe for generating synthetic test data with the Claude API (model `claude-sonnet-5-5`), Claude writes a `<planning>` block alongside the values it invents.

The block has two parts. It opens with a summary of the prompt template and of what the template's creator wants from it. It then goes through the variables one at a time, stating who would supply each one in production and what a realistic value looks like.

The recipe's example is a customer support chatbot for the fictional Acme Corporation, with the variables `DOCUMENTS` and `QUESTION`. The plan's summary says the creator wants accurate, policy-grounded answers with no invented information. It also lists three kinds of question that the bot should handle: those the policies cover, those they only partly cover, and those they don't cover.

For `DOCUMENTS`, the plan identifies the company or a developer as the supplier. The content probably comes from a knowledge base, a CMS or a database of policy pages, and a retrieval system or a static config inserts it into the prompt. A realistic value therefore has these traits:

- It runs to several hundred words.
- It uses headings or a Q&A format.
- It states concrete details such as timeframes, fees, conditions and contact info.
- It keeps a neutral, professional tone.

The plan adds that a few edge-case details, such as exceptions and conditions, make the test case more useful. One generated policy, for example, allowed returns on most items but treated clearance items as final sale.